An organization can serve its Claude Code managed settings in one of two ways: from one organization-wide settings document, or from profiles based on user groups. The choice is called the serving mode, and it can be switched. A switch leaves a record in the Claude Compliance API activity feed under the type `org_claude_code_managed_settings_mode_updated`, which this request selects:

```
GET /v1/compliance/activities?activity_types[]=org_claude_code_managed_settings_mode_updated
```